**Typed commands and automatic skills**

Plugins in anthropics/financial-services offer two ways for functionality to start. When a task matches a skill's trigger conditions, the skill is invoked automatically, bringing detailed knowledge and workflows for that task; this content is written in `skills/*/SKILL.md`. When a user wants to call something explicitly, a slash command of the form `/plugin:command-name` does it, and each command is defined by a markdown file matching `commands/*.md`.